**Getting rid of a scheduled task Claude runs in Slack**

Asking Claude directly is one way to delete a Claude Tag routine, meaning a scheduled or run-once task, as long as the request is made in the same channel or direct message where the routine was created. Pausing or disabling it is not deletion; the routine stays on record. For routines that belong to a channel, an Owner has an additional place to delete them: the **Scheduled work** tab.